`BedrockBackend.builder()` in Anthropic's Java SDK lets you supply an Amazon Bedrock bearer token programmatically. Give the token to `.apiKey(...)`, choose a region with `.region(...)`, and use the built object as the client's backend. The `Region` type is imported from `software.amazon.awssdk.regions.Region`. A bearer token is an alternative to AWS credentials for authenticating with Bedrock.

```java
import com.anthropic.bedrock.backends.BedrockBackend;
import com.anthropic.client.AnthropicClient;
import com.anthropic.client.okhttp.AnthropicOkHttpClient;
import software.amazon.awssdk.regions.Region;

AnthropicClient client = AnthropicOkHttpClient.builder()
    .backend(BedrockBackend.builder()
        .apiKey("your-bearer-token")
        .region(Region.US_WEST_2)
        .build())
    .build();
```